An engineering director had two projects to staff with models in late 2024. One was an assistant that handles all sorts of requests, and the other was a pipeline that repeats the same narrow job in very large numbers. Anthropic's December 3, 2024 announcement matched a Claude option to each kind of work.

For general use cases, Anthropic positioned Claude 3.5 Haiku with latency optimization, the faster version powered by the AWS Trainium2 chip. For high-volume, repetitive use cases, it positioned distilled Claude 3 Haiku, which receives knowledge from Claude 3.5 Sonnet through Amazon Bedrock Model Distillation. Anthropic framed both as added choices for developers seeking the optimal balance of price, performance and speed. Each became available in preview in Amazon Bedrock that day, and Anthropic directed developers to the Amazon Bedrock console to get started.